`GetTaskResult` is the result type of `tasks/get` in SEP-2663, the MCP Tasks Extension proposal created 2026-04-27. It combines `Result` with `DetailedTask`, the union of status-specific task shapes. Its `resultType` discriminator MUST be `"complete"`, not `"task"`, because this object is the standard result shape for `tasks/get`. The same requirement applies to `UpdateTaskResult`, returned by `tasks/update`.

```typescript
type GetTaskResult = Result & DetailedTask;
type UpdateTaskResult = Result; // empty acknowledgement
```

The proposal is Final and serves as a historical record. Authoritative requirements are in the current Model Context Protocol specification.